**New here. I know `memstore_` and `mem_`, but what are these `memver_` objects for?**

A `memver_...` ID identifies a memory version. In Claude Managed Agents, a memory store (`memstore_...`, public beta) holds small text documents called memories (`mem_...`) that persist across sessions. Each time a memory is mutated, whether it is created, modified or deleted, the platform creates a memory version: an immutable snapshot tied to that mutation. These snapshots are the basis for two jobs. For auditing, they show what changed in a memory and which actor changed it. For rollback, they hold the memory's earlier states. In the Python SDK you reach them through `client.beta.memory_stores.memory_versions`, which offers `list`, `retrieve` and `redact`.